**Q: How urgent is a `529` on session writes? It's late and I'd like to look tomorrow. Self-hosted Claude Managed Agents, Docker Compose.**

Check one thing now: whether Docker's disk is full. On Linux, this shows it:

```bash
df -h
```

Session volumes and the database live on that same disk. Once it fills, PostgreSQL can stop within minutes, and at that point reads fail along with writes. You then have to free space and restart the database.

If the disk still has room, the server might simply be under load, and retrying the request is the right response. For requests that write data, a `529` can mean either one, so the disk check comes first.